**Q: Is there a way to launch Claude Code with MCP servers I hand it on the command line and have it ignore the repo's `.mcp.json`?**

Start the session with `--strict-mcp-config`. Claude Code then loads the MCP (Model Context Protocol) servers you supply through `--mcp-config` and passes over those configured in places such as `.mcp.json`, the file that holds project-scoped servers. One part depends on your version. Interactive sessions normally ask you to approve project-scoped servers, and skipping that prompt for the servers Claude Code isn't loading needs Claude Code v2.1.246 or later. If your organization uses a managed MCP file (`managed-mcp.json`), check how the flag behaves under it first.